# From .pptx to JPEG in two stages

The pptx skill in Anthropic's anthropics/skills repository on GitHub instructs Claude to check a presentation visually by looking at an image of each slide. A skill is a folder of instructions and scripts that Claude loads for a specialized task, and this one handles PowerPoint files. It produces slide images through an intermediate PDF, using two outside tools in turn.

LibreOffice handles the first stage. Its program is called `soffice`, and the skill reaches it through `scripts/office/soffice.py`, which configures LibreOffice automatically for sandboxed environments:

```bash
python scripts/office/soffice.py --headless --convert-to pdf output.pptx
```

The second stage belongs to `pdftoppm`, a tool from Poppler. It takes the PDF made by LibreOffice and writes JPEG files whose names begin with `slide`, the last argument of the command:

```bash
pdftoppm -jpeg -r 150 output.pdf slide
```

Both LibreOffice and `pdftoppm` appear in the skill's list of dependencies.

The filenames from the second stage vary with the length of the deck. According to the skill, `pdftoppm` zero-pads the number in each name, meaning it adds leading zeros, according to the page count:

| Pages in the deck | Name of the first image |
|---|---|
| Under 10 | `slide-1.jpg` |
| 10-99 | `slide-01.jpg` |
| 100 or more | `slide-001.jpg` |

The opening slide of an 8-page deck is therefore `slide-1.jpg`, while the opening slide of a 30-page deck is `slide-01.jpg`.